A release engineer, Adaeze, keeps two checkouts of one repository in different folders, one per release branch. She runs the same Claude Agent SDK script in both and wonders why their system prompts are not identical.

The script uses the `claude_code` preset, the Claude Code CLI's system prompt. That preset embeds the auto memory location in the system prompt. The location defaults to an absolute path under `~/.claude/projects/`, named for the repository's path on disk. A checkout in another folder therefore gets another location, and so does another user or another machine. Sessions whose locations differ can't share a prompt cache entry by default.

To move the location out of the system prompt and into the first user message, Adaeze sets `excludeDynamicSections: true` on the preset object in TypeScript (v0.2.98 or later) or `"exclude_dynamic_sections": True` in Python (v0.1.58 or later).